Use Claude Tag read-only mode in either of two cases. One is that people's changes keep undoing the values set by your pipeline, meaning the scripts or Terraform configuration that call the Claude Tag API. The other is that you want changes to Claude's settings to pass through that pipeline. The mode limits manual changes in claude.ai and Slack, with some exceptions. The API is in beta, and only Claude Enterprise organizations have access to it.